If Organization settings > Members lists you as an Admin in your nonprofit's Claude account, find an Owner to work alongside you: an Admin can invite and remove people but can't change the organization settings involved in setting up an AI use policy. Owner and Primary Owner are the two roles that Claude Academy's tutorial on nonprofit data handling and AI use policy is written for, whether the plan is Team or Enterprise.